**Troubleshooting Code Review on GitHub**

Code Review is the managed service, on Team and Enterprise plans, that posts Claude's findings on pull requests (PRs) through the Claude GitHub app.

*"I don't know where to enable it."* The control is the **Allow code review** switch, located in the Code review section of the Claude Code admin settings. An Owner of the Claude organization is the one who turns it on. That Owner goes on to install the Claude GitHub app, choose the repos it watches and set when it runs.

*"Our Claude Owner doesn't own the GitHub organization."* These are separate roles. In this case an owner of the GitHub organization has to install and link the app first.

*"Claude found a bug but didn't fix it."* Nothing is broken. The service posts findings only and never pushes fixes. The author changes the code and pushes.

*"The PR has serious findings, yet Claude hasn't blocked it."* Code Review neither approves nor blocks a PR. Claude flags issues and a human decides.

*"I want to check my fix before I push."* Run `/code-review` from your own terminal. It carries out a review of your diff by itself, and adding `--fix` applies the findings of that review to your working tree. Those are the terminal review's findings, produced by its own run.

*"We need Claude to make changes in CI."* That need belongs to the other way of putting Claude on pull requests, the Claude Code GitHub Action, which you wire up in a workflow yourself. Code Review is the right tool for PR reviews and the place to begin, while the action takes over once Claude has to do something instead of commenting on it.